**Must we upgrade the server before agents can name a more recent model? We run self-hosted Claude Managed Agents straight against the Claude API.**

Usually not. When `inference.provider` is `anthropic` (the Claude API, which is the default) or `bedrock` (Amazon Bedrock), the server looks in the provider's model list and finds models that are newer than its own release. In the typical case you change no setting and name the model in the agent by its Claude API ID.

Saving the agent tells you whether the lookup worked. If the server hasn't found the model, the save fails with `model is not supported`. Two causes are worth checking then: the server can't read the model list, or Amazon Bedrock lists the model under another ID.